**We run the browser on a cloud VM. Which internal addresses remain reachable with a URL policy on?**

Several do. The URL policy in the beta SDK browser toolset (Python and TypeScript) checks only URLs passed to `navigate`. A redirect, or a link Claude clicks, can still land the browser on:

- loopback: `localhost` and `127.0.0.1`
- link-local addresses, including the cloud metadata address `169.254.169.254`
- private network ranges

Egress rules on the container, which restrict outbound traffic, can shut out the link-local and private addresses. Loopback is the exception to plan for: rules that are enforced outside the container have no way to block it. Checking requests inside your driver with the same rules as the policy, and isolating the browser host per session, are also among the recommended steps.